**`prompt_cache`**

`prompt_cache` is an object in the JSON that Claude Code sends on stdin to a status line script. It carries the session's prompt cache statistics for the main conversation, including the hit ratio, the misses and whether the cache is warm. It is absent until the main conversation's first API response, and it requires Claude Code v2.1.251 or later. Three of its fields look like this:

```json
{
  "prompt_cache": {
    "warm": true,
    "misses": 2,
    "hit_ratio": 0.91
  }
}
```